Sizing a storage budget, a developer at a wine distributor wants to know which records of Claude activity the company must keep on its own disks and how long the others stay retrievable. For a Claude Enterprise organization, the answer depends on the data source.

Compliance API local sessions, which run on users' machines, are held by Anthropic for 6 years by default. If the organization has set a finite custom conversation retention period, that period applies instead. In organizations with HIPAA readiness enabled, the period is 30 days.

Compliance API remote sessions, which run in the cloud, are also held by Anthropic, but they have no default period. The 6-year figure should not be assumed for them.

OpenTelemetry logs from Cowork and Claude Code live on the company's own infrastructure under its own policies, so they are the source that needs disk space from the start.